**Q: Plan worked this morning. At lunch I signed in to our other Anthropic org from the CLI, and now Terraform won't even plan. Did I corrupt my state?**

More likely you changed which credential Anthropic's Terraform provider picks up. Each `ant auth login` makes its profile the active one. After `ant auth login --profile research`, an unaliased default provider block that sets no `profile` starts using the research profile too, unless an environment variable comes earlier in the credential lookup order. That profile belongs to a different organization, so the provider stops with an error before any plan or apply.

Reactivate your usual profile and try again:

```
ant profile activate default
```

An aliased block with `profile = "research"` keeps using the research profile, because a block that sets `profile` ignores every other credential in the environment.